**Producing an AWS identity token for the Anthropic Python SDK**

To federate a Python workload on AWS to the Claude API, the Anthropic SDK needs a function that returns an STS-issued identity token for the Anthropic audience. That function builds a region-pinned `boto3` STS client, requests a 300-second token signed with RS256, and returns one field of the response:

```python
import boto3

def get_sts_web_identity_token() -> str:
    sts = boto3.client("sts", region_name="us-east-1")
    resp = sts.get_web_identity_token(
        Audience=["https://api.anthropic.com"],
        SigningAlgorithm="RS256",
        DurationSeconds=300,
    )
    return resp["WebIdentityToken"]
```

The parameters are `Audience`, `SigningAlgorithm` and `DurationSeconds`, and the method doing the work is `sts.get_web_identity_token`. The finished function becomes the SDK's `identity_token_provider` for Workload Identity Federation.